**Same model, two requests, possibly one mark**

Take two requests to Claude Opus 4.6 on a supported platform: one leaves sampling parameters at their defaults, and the other changes `top_p`. As reported on November 16, 2026, the first response carried a mark identifying AI-generated text, while the second might not. A non-default `temperature` or `top_k` raised the same possibility, and Claude Opus 4.5, Claude Sonnet 4.5, and Claude Haiku 4.5 were covered alike. The mark is Anthropic's text watermark.